Marcus, an on-call lead at an online retailer, wants numbers before his team depends on a Model Context Protocol (MCP) library. How fast does someone look at a bug report, and how long can a serious failure stay open?

Tier 1 (Fully Supported) of the MCP SDK tier system sets these requirements:

- **Conformance tests:** a 100% pass rate on the applicable required tests of the MCP conformance suite.
- **New protocol features:** implemented before the new spec version is released, on a timeline agreed per release based on feature complexity.
- **Issue triage:** within 2 business days. Triage means labeling an issue and deciding whether it is valid, not fixing it.
- **Critical bugs:** `P0` issues resolved within 7 days.

Marcus can see which SDKs currently hold Tier 1 on the MCP SDKs page.